**Call prep ready at the start of the day**

A seller can begin each workday with a single doc that covers every meeting involving people outside the company. For each meeting, Claude lists the attendees, the way the most recent email thread ended, and the open Salesforce opportunities, naming a source for every point. The instructions forbid Claude from sending or scheduling anything. This setup is an example Claude scheduled task named Weekday call briefs, set to run weekdays at 7:30 AM.